Priya maintains a payments service and keeps a second terminal tab open for one purpose: printing whichever file Claude has just mentioned. Every review turns into copying a path, switching tabs and switching back.

The Claude Code CLI can show the file next to the chat instead. In fullscreen rendering, the research-preview display mode with mouse support that `/tui fullscreen` turns on, she clicks an underlined file path in Claude's reply, or a file link in a tool call. The file from her working directory then appears beside the conversation.

Three conditions have to hold. She needs a git repository, her terminal must be at least 110 columns wide, and Claude Code must be v2.1.335 or later. The VS Code integrated terminal is excluded, so she uses a different terminal for this.